**Creating, reading, changing and removing user profiles from Rust (beta)**

On the collection path `/v1/user_profiles`, a `POST` creates a profile and yields `BetaUserProfile`, and a `GET` yields `Page<BetaUserProfile>`. On `/v1/user_profiles/{user_profile_id}`, a `GET` reads and a `POST` updates the profile, each yielding `BetaUserProfile`, while a `DELETE` yields `BetaDeletedUserProfile`. The Anthropic Rust SDK names these five operations `create(UserProfileCreateParams)`, `list(UserProfileListParams)`, `retrieve(UserProfileRetrieveParams)`, `update(UserProfileUpdateParams)` and `delete(UserProfileDeleteParams)`, and places them on the beta client `client.beta().user_profiles()`.

```rust
// changes is a UserProfileUpdateParams
client.beta().user_profiles().update(changes).await
// returns BetaUserProfile
```